Chat search and memory are two Claude capabilities for working with earlier conversations. Chat search lets a user search past conversations. Memory lets Claude remember key details across sessions. For Claude Enterprise organizations, both fall under projects and knowledge management, and memory is also counted among Claude's personalization features, the options that shape Claude's responses.